Financial advisors depend on a record of what their clients want, what worries them and where planning opportunities lie, captured across every client interaction. Conversation intelligence and meeting insights are part of the same body of client data. Bringing that data within Claude's reach is the stated job of Zocks, according to the Zocks entry in the Claude marketplace.